A cardiologist collaborating on a chromatin study is handed a list of hits that are only coordinates, like `chr1:1000-2000`. He asks his analyst which genes lie nearest.

The scvi-tools skill in Anthropic's Bio-Research plugin covers the preparation in its reference for PeakVI, a deep generative model for single-cell ATAC-seq data. Nearest-gene annotation is done with pybedtools or a similar tool, and the peak names are first parsed into BED format. Each name is split on ':' for the chromosome and on '-' for the start and end:

```python
import pandas as pd

def parse_peak_names(peak_names):
    """Parse peak names into bed format."""
    records = []
    for peak in peak_names:
        chrom, coords = peak.split(':')
        start, end = coords.split('-')
        records.append({
            'chrom': chrom,
            'start': int(start),
            'end': int(end),
            'peak': peak
        })
    return pd.DataFrame(records)

peak_bed = parse_peak_names(adata.var_names)
```

The result is a pandas DataFrame with chrom, start, end and peak columns.